**`session_thread_id` on `agent.tool_use` events**

On the session-level stream of a Claude Managed Agents multiagent session (beta), the `session_thread_id` field of an `agent.tool_use` event marks a tool call cross-posted from a child agent's thread. A client that also reads each child's own thread stream already receives that call there, so the session loop should handle only tool calls that lack the field. With the Python SDK:

```python
for ev in stream:
    if ev.type == "agent.tool_use" and not ev.session_thread_id:
        print(f"[{ev.name}]")
```

Without the second condition, each cross-posted call would be displayed twice.